**The tightest way to shape an agent's answer**

Developers who want a Claude API agent to end its task with only the required fields, and no narration leading up to them, can turn the answer into a tool call. They define the desired format as a tool schema, and the model calls that tool when it is ready to hand over its result. No other output shape constrains an agent as closely as this tool for submitting the final answer.